Comparing notes, three developers of a pothole-report sorter on Azure Functions each remember a different token-lifetime number for their Claude API connection. All three numbers are real values of `max_jwt_lifetime_seconds`, the setting on an Anthropic federation issuer (the record for a Microsoft Entra tenant in Workload Identity Federation) that caps the token lifetime it accepts.

| Value | Where it comes from |
| --- | --- |
| 1 hour | The issuer's default |
| `7500` | Set by the **Microsoft Entra** tile of the Claude Console's **Connect workload** wizard |
| `86400` | What managed identity workloads need |

The sorter runs under a managed identity, and Azure issues those tokens with up to 24 hours between `iat` and `exp`, so `86400` is the value to keep. It carries a cost: a leaked Entra token stays exchangeable for longer. If one leaks, disable the federation rule.